Two startups each built their own add-on to the Model Context Protocol (MCP), and both picked the same short name. Amara, an engineer at one of them, wants a naming scheme that keeps her company's work from clashing with anyone else's.

An MCP extension identifier has the form `{vendor-prefix}/{extension-name}`, and the prefix is what prevents collisions. Official MCP extensions use the vendor prefix `io.modelcontextprotocol`. For a third-party extension like Amara's, the recommendation is to use a reversed domain name that the author owns, much like Java package naming. A company that owns `example.com` would use `com.example/` as its prefix, giving a name such as:

```
com.example/my-extension
```

Amara reverses her company's own domain the same way and puts her extension name after the slash.